The full path of the `cold-start-interview` skill in the `employment-legal` plugin (anthropics/claude-for-legal) is described as taking 15 minutes. Beyond the quick path, it adds the user's real termination review triggers and high-risk flags extracted from prior memos, offer-letter and severance templates, state-specific handbook supplements, worker-classification defaults and leave-tracker integration. The first command below runs the whole interview at any time, and the second redoes one part.

```
/employment-legal:cold-start-interview --full
/employment-legal:cold-start-interview --redo <section>
```